Where does Claude's reasoning sit in a Messages API response? It sits at the front of `content`, before any `text` or `tool_use` block, inside thinking blocks. The front isn't the only place, though: when server tools are in use, a tool result can be followed by additional thinking blocks in the same response. A parser should cope with zero such blocks, a single one, or a run of several, and should expect each to carry either reasoning or one progress update.